# How to Move a Protected TypeScript MCP Server Off Localhost

These steps start from the TypeScript example server in the Model Context Protocol (MCP) authorization tutorial for protocol revision 2026-07-28. That server speaks plain HTTP, listens only on localhost, and rejects any other `Host` header.

1. **Set the server URL.** Use the exact `https` URL that clients connect to. It becomes the `resource` in the Protected Resource Metadata (PRM) document that clients fetch during discovery, and it is the expected token audience. If the URL has no path, `new URL()` appends a trailing slash, and the token's `aud` has to include that slash.
2. **Match the route.** When the URL's path isn't `/mcp`, change the `app.all` path.
3. **Add TLS.** Clients must connect over HTTPS, so put the server behind a reverse proxy or load balancer that terminates TLS and preserves the original `Host` header. With a proxy on the same machine, keep listening on localhost and change only the accepted hosts and origins.
4. **Configure hosts and origins.** Pass `host`, `allowedHosts` and `allowedOrigins` to `createMcpExpressApp`, and change the address given to `app.listen` (except in the same-machine case). Entries in both lists are host names with no scheme and no port, such as `mcp.example.com`. When no browser client connects, pass `allowedOrigins` as an empty list, because the SDK skips the `Origin` check without it.
5. **Hide stack traces.** Set `NODE_ENV=production` so that Express doesn't send them to clients.
6. **Serve browser clients, if any.** An entry in `allowedOrigins` doesn't turn on CORS. Add CORS middleware that answers preflight requests before authentication runs and exposes the `WWW-Authenticate` header.